Results returned by web_search and web_fetch can themselves contain URLs, and a Claude Managed Agents agent defined in Terraform can be told which of those results web_fetch may draw URLs from. The default is "all"; the alternatives are "none", an `only` list and an `except` list, in which the two permitted names are "web_search" and "web_fetch". In the Anthropic Terraform provider's `anthropic_beta_agent` resource, the attribute that holds this choice is `web_fetch.url_sources.server_tool_results`. This fragment excludes URLs found in web_fetch's own results:

```terraform
server_tool_results = {
  except = { tools = [{ name = "web_fetch" }] }
}
```